`elm.relay.anthropic.com` and `maple.relay.anthropic.com` need four settings on a forward proxy that inspects all connections of a Claude Enterprise MCP tunnel stack. First, allow the WebSocket upgrade over HTTP/1.1. Second, pass the `Authorization` and `X-Relay-*` headers unchanged. Third, allow binary messages of up to 128 KiB. Fourth, forward each binary message, ping, and pong with no added delay. The tunnel client uses WebSocket to reach these hostnames.